**`allowedPrompts` on the `ExitPlanMode` tool**

`allowedPrompts` is an optional field on the input of `ExitPlanMode`, the TypeScript Agent SDK tool that exits plan mode. The field is deprecated and ignored. Claude Code keeps accepting it so that existing callers and transcripts validate.

```typescript
type ExitPlanModeInput = {
  /** Deprecated: no longer used. */
  allowedPrompts?: Array<{
    tool: "Bash";
    prompt: string;
  }>;
  [k: string]: unknown;
};
```

Before Claude Code v2.1.205, `allowedPrompts` requested prompt-based Bash permissions for implementing the plan.